`UnsupportedProtocolVersionError`, the error a server returns when it does not implement the requested protocol version, gives the client a way forward in Model Context Protocol (MCP) revision `2026-07-28`. The client SHOULD look through the error's `supported` list, choose a version that both sides support, and send the request again. If the list holds no compatible version, the client SHOULD surface an error to the user instead.